A Python package mirror that asks for no login can serve Claude Science even when code is run directly on Windows instead of in the virtual machine. A mirror here means an organization's own source for packages. The support described covers login-free Python mirrors only, and it requires updating the Claude desktop app to version 19.39161 or later.